Dozens of workers at Stefan's sales-scheduling company each need Zoom credentials for every API call. As the platform architect, he would like them to share one token and to renew it from one place at a time.

The `TokenBroker.getToken()` example in the Zoom plugin's distributed meeting fallback reference (`anthropics/knowledge-work-plugins`) combines a cache with a distributed lock. It first reads the cache key `zoom:s2s-token` and returns that access token if more than 60 seconds of life remain:

```ts
const cached = await this.cache.get('zoom:s2s-token');
const now = Date.now();
if (cached && cached.expiresAtMs - now > 60_000) {
  return cached.accessToken;
}

const gotLock = await this.lock.acquire('zoom:s2s-token:refresh', 10_000);
```

When the token is missing or has 60 seconds or less left, the broker takes the lock `zoom:s2s-token:refresh`, with a 10,000 ms TTL (time to live), before fetching a fresh token. The holder fetches, caches and returns the token, and it releases the lock in a `finally` block, so a failed fetch also frees it.